# Decision guide: `"default"` or a list of fallback models

The `fallbacks` field of server-side fallback (a Claude API beta) tells the API where to send a request that a safety classifier refused. With the `server-side-fallback-2026-07-01` header, it takes either `"default"` or a list of models.

**Who picks the model?** With `"default"`, the refusal's category picks it, following per-model routing that Anthropic maintains and can revise. With a list, you name 1 to 3 models, which get one attempt each in the order written. Any other count is a 400 error. The entries must come from the requested model's permitted fallback models and, after aliases resolve, be distinct from each other and from the requested model.

**Do you need per-model settings?** Choose a list. Default routing offers no entry on which to put them.

**Does the request use async tools?** Every listed model has to support them, whereas default routing passes over models that lack support. A request with forced tool use likewise needs each listed model to accept it.

**Are there images marked `"oversized_image": "error"`?** A list causes them to be checked in advance against all named models, and the target size given in the error suits every one. Default routing removes any model that would resize the image.

**What doesn't affect the choice?** Server tools, the MCP connector and the advisor tool carry over to the fallback model, which can call them. Images from MCP tools are left out, without an error, once a fallback model has taken over.

A list suits an application that needs fixed models and settings. `"default"` suits one that can let the API select and skip models.